# How to add CMEK to a Legacy ZDR organization on Claude Platform

An organization on legacy zero data retention (Legacy ZDR) can adopt customer-managed encryption keys (CMEK) on Claude Platform without giving up Legacy ZDR everywhere. The change applies to the workspace that you switch to **Standard data retention**, and your other workspaces keep Legacy ZDR.

**1. Pick the workspace.** Treat this choice as lasting. Once a key is attached, data retention can't be turned off for that workspace.

**2. Check whether it is the default workspace.** Attaching a key to the default workspace means you can't turn off retention there, even for requests from people who didn't choose a workspace. Decide whether you want those requests under retention before you go on.

**3. Choose your CMEK setup page and follow it to the attach step.** Three things happen in that step:

- You switch the workspace to Standard data retention.
- You attach your key.
- You accept the data retention terms.

**4. Know the way back.** The keyed workspace itself can't return to a state without retention. If you later want that traffic in a workspace that doesn't retain data, create a new workspace and move the traffic to it.

At the end, the organization runs both arrangements side by side: the workspace you switched retains data and has your key, while the ones you left alone continue under Legacy ZDR.